**`POST /v1/messages/count_tokens` (Claude API)**

`POST /v1/messages/count_tokens` is the Token Count endpoint of the Claude API. It reports how many tokens a Message contains, and the count covers tools, images, and documents. The endpoint only measures: no Message is created by the call. The response is a `MessageTokensCount` object whose `input_tokens` number is the total across the messages, system prompt, and tools that were sent.

```bash
curl https://api.anthropic.com/v1/messages/count_tokens \
    -H 'Content-Type: application/json' \
    -H 'anthropic-version: 2026-10-21' \
    -H "Authorization: Bearer $ANTHROPIC_API_KEY" \
    -d '{
          "messages": [{"role": "user", "content": "Hello, world"}],
          "model": "claude-opus-5-5"
        }'
```